**Uploaded a screenshot. Which constructor?**

*I've put a chart screenshot through the Claude Files API from Rust and have its ID. Every example I've copied so far deals with PDFs. What do I use to show Claude a picture?*

Use `ImageBlockParam::from_file_id`. The Anthropic Rust SDK has separate content block types for the two kinds of uploaded file, and both offer a constructor named `from_file_id`:

- An image is referenced with `ImageBlockParam::from_file_id`.
- A document, such as a PDF, is referenced with `DocumentBlockParam::from_file_id`.

The PDF examples you copied use the second one, so for your screenshot the type name is what you change. The ID itself comes from the same place in both cases: the `id` of the value that `client.files().upload(...)` returns.